**Troubleshooting: a Claude Managed Agents session shows no output files**

*Symptom:* an agent in Claude Managed Agents (beta) finished its turn, but a Files API list call filtered by `scope_id` (the session ID) returns none of the expected deliverables, or the call returns an error.

**Did you list too soon?** Output files become visible in `files.list` about 1-3 seconds after the `session.status_idle` event, because indexing takes a moment. One or two retries cover that lag.

**Could the agent write files at all?** Creating files under `/mnt/session/outputs/` depends on the `write` tool or the `bash` tool being enabled for the agent. With neither available, the agent has no way to create output files.

**Is the environment self-hosted?** A self-hosted sandbox, where tools execute in a container you control, has no `/mnt/session/outputs/` directory, and its worker does not upload deliverables. In that setup, put the full path of an output directory, located under the working directory, in the agent's system prompt, and gather the files yourself.

**What does the command line show?** The `ant` CLI runs the same query independently of your application code:

```
ant beta:files list --scope-id <session_id> --beta managed-agents-2026-04-01
```

**Is the filter itself unavailable?** An older SDK or an error from the endpoint can leave you without `scope_id` filtering. As a stopgap, send the session a follow-up `user.message` that asks the agent to `read` every file under `/mnt/session/outputs/` and return the contents. The file bodies stream back as `agent.message` text. Only text files can be retrieved this way, and their content costs output tokens, so return to the Files API once the filter works.